API traffic doesn't stop the moment a customer-owned Amazon S3 bucket rejects Anthropic's writes of Sealed Safety Data. A workspace can go on serving requests for as long as 24 hours, and beyond that point they might be refused. This window is the grace period of Enterprise Frontier Safeguards (EFS), a beta feature. Successful responses during those hours therefore don't show that the bucket is accepting data.